Reading the wrong field can mislead a pre-flight check for sandbox support on the Claude API. Whether sandboxed code may call the request's other tools, as in programmatic tool calling, is reported by the top-level `capabilities.code_execution` value in the Models API, and that is not the same as accepting the tool. Whether a model will take the code execution tool at all is the question to settle before sending a request, and its answer is in `capabilities.server_tools.code_execution.supported`.